Ravi's team has firm habits about how code and documents look, and he is tired of spelling them out every time he asks for something new.

With Claude Code he can point at existing work as the example to follow. The Claude Code prompt library shows this for new code:

```text
look at how the existing webhook handler is implemented to understand the pattern, then build a payments webhook handler the same way
```

It shows the same idea for code comments:

```text
find the public functions in src/auth/ without JSDoc comments and add them, matching the style already used in the file
```

A third example applies it to prose. It tells Claude to read the past documents in a folder "to learn the structure and voice" and then draft a new one. In each case Ravi names the existing handler, file or folder and substitutes his own paths.